**`scope.workspace_id` in Claude Admin API key responses**

`scope.workspace_id` holds the real ID of the workspace an API key is scoped to, and that includes the default workspace. It is part of `scope`, which replaces the top-level `workspace_id` in list, retrieve and update responses for API keys in Claude API version `2026-10-21`. A key scoped to the organization has no workspace ID; its `scope` is:

```json
{"type": "organization"}
```

The `workspace_id` filter on the API key list endpoint did not change.